No two Claude models share a prompt cache. Moving a refused conversation to a second model therefore triggers cache writes there, which cost more than cache reads. To avoid paying the write price for content that the first model had read from its own cache, the retry can send a token taken from the refusal, and that content is then billed at the read price. The refused request and all other retry tokens cost what they usually do. This Messages API beta is fallback credit, enabled with `fallback-credit-2026-07-01`.